Priya is writing a Rust service for a furniture workshop. Its agent should keep notes such as "this customer prefers oak" from one job to the next. She already has a store for these notes and needs to add the first entry.

In the Anthropic Rust SDK (anthropic-sdk-rust), the entries inside a memory store are called memories, and they have their own beta client, `client.beta().memory_stores().memories()`. It offers five methods: `create`, `retrieve`, `update`, `list` and `delete`. Priya wants `create`, which takes a `MemoryCreateParams` value and sends `POST /v1/memory_stores/{memory_store_id}/memories`. Awaiting the call returns a `BetaManagedAgentsMemory`.

```rust
// params: MemoryCreateParams
// returns BetaManagedAgentsMemory
client.beta().memory_stores().memories().create(params).await
```

The path contains the store's ID, so the new memory belongs to that one store.